**Q: Font sizes in the anthropics/skills pptx skill?**

Anthropic's pptx skill, the instructions Claude loads for PowerPoint files, sets a point-size range for each of four text elements:

| Element | Size |
|---|---|
| Slide title | 36-44pt bold |
| Section header | 20-24pt bold |
| Body text | 14-16pt |
| Captions | 10-12pt muted |

Titles and section headers are the two bold levels, and captions are the smallest and are muted. The skill also warns against skimping on size contrast, noting that titles need 36pt or more to stand out from 14-16pt body text.